# Design note: giving a team's deploy pipeline its own identity

**Goal.** Each team in our Claude Console organization gets a workspace and a pipeline identity, provisioned with the Admin API through the Anthropic Python SDK (`anthropic>=1.1.0`, `client.beta.organization`).

**Identity.** The pipeline runs as a service account, a non-human organization member meant for CI jobs and backend services. It carries an organization role plus workspace roles, as a person would, so its credentials don't depend on one employee's account. The provisioning client signs in with the `org:admin` OAuth credential, the only one that the service account endpoints accept.

**Naming.** A service account `name` allows lowercase letters, digits and hyphens, and it must be unique across the organization. We keep `TEAM` within those characters and prefix it with `ci-`.

**Metadata.** Ownership and cost center go into workspace `tags`, our own key-value data that is returned whenever the workspace is read.

**Timing.** An object that is only seconds old may briefly produce a 404 on the service account endpoints, or be missing from a list. The grant refers to two new objects, so it retries on 404.

```python
import time
import anthropic

client = anthropic.Anthropic(profile="admin")
TEAM = "research-20260826-180659"

def retry_on_not_found(call, attempts: int = 6, delay: float = 5.0):
    for attempt in range(attempts):
        try:
            return call()
        except anthropic.NotFoundError:
            if attempt == attempts - 1:
                raise
            time.sleep(delay)

workspace = client.beta.organization.workspaces.create(
    name=TEAM,
    tags={"team": "research", "cost-center": "4711"},
)
service_account = client.beta.organization.service_accounts.create(
    name=f"ci-{TEAM}",
    description="Deploy pipeline for the research team",
)
grant = retry_on_not_found(
    lambda: client.beta.organization.service_accounts.workspaces.add(
        service_account.id, workspace_id=workspace.id, workspace_role="workspace_developer"
    )
)
```